**Cheat sheet request: removing a Managed Agents session budget, every SDK plus the CLI.**

Each form below goes on a session update in Claude Managed Agents (beta):

* JSON: `"budget": null`
* CLI: `--budget null`
* Python: `budget=None`
* TypeScript: `budget: null`
* Ruby: `budget: nil`
* C#: `Budget = null`
* Java: `.budget(Optional.empty())`
* Rust: `.budget(Nullable::Null)`
* Go: `Budget: param.NullStruct[anthropic.BetaManagedAgentsBudgetLimitParam]()`
* PHP: `requestOptions: ['extraBodyParams' => ['budget' => null]]`

All of them remove the spend ceiling entirely and resume the work that the budget paused. The step can't be undone in any language, since a session whose budget was removed cannot be given a new one. To keep a ceiling in place, send a new `max_list_cost` rather than a null.